How many response types does a museum network's admin console need for claude.ai project labels? Its developer has drafted one for reading, one for saving and one for deleting, plus an extra fetch after each save to refresh the screen.

One type is enough. In the Admin API for Claude Enterprise project tags (beta for eligible organizations, header `ce-project-tags-2026-10-09`), setting tags and reading tags return the same object:

```json
{
  "type": "project_tags",
  "claude_project_id": "claude_proj_01KGp4eZNug9ri4kE35RSppq",
  "tags": {
    "cost_code": "CC-4410",
    "team": "research"
  }
}
```

The `tags` field maps each tag key name, the category, to the project's value for it. After a change it contains all of the project's tags, including those that the request didn't mention. After a removal it contains the tags that are left. The console can therefore redraw from the response of the Python SDK's `client.beta.organization.apps.projects.tags.update` directly.